A backend lead named Efua tested her organization's rule against reading `.env` files. In the terminal, Claude Code was stopped as expected. In Claude Desktop's Code tab, nothing stopped her.

Her administrator's Claude apps gateway policy, in `gateway.yaml`, held the rule under the legacy `cli` key:

```yaml
cli:
  permissions: { deny: ["Read(./.env)"] }
```

Under `cli`, the Code tab receives only derived settings rather than the full block, so a scoped rule like `Read(./.env)` does not stop a user there. When the gateway finds `cli` in a policy that also has a `desktop` key, it prints a warning at boot and starts anyway, so a running gateway does not show that the rule reaches the Code tab.

Renaming the block to `code` lets the settings cover the Code tab too. That key needs gateway version v2.1.296 or later, a `desktop` key, and setup on users' machines, and web search turns off in Claude Desktop.